An accountant at a design agency wants last month's Claude API usage in a spreadsheet, and the office administrator has been retyping figures for him.

The Claude Cookbook's Python function `export_usage_to_csv` automates this with Anthropic's Admin API and an `sk-ant-admin...` key. It queries `usage_report/messages` with `bucket_width: "1d"` and `"group_by[]": ["model", "service_tier", "workspace_id"]`, covers 30 days by default, and follows `next_page` for up to 20 pages. For each page's parsed JSON, `response`, it adds one row per result:

```python
rows = []  # created once, before paging
for bucket in response.get("data", []):
    date = bucket["starting_at"][:10]
    for result in bucket["results"]:
        cache_creation = result.get("cache_creation", {})
        rows.append({
            "date": date,
            "model": result.get("model", ""),
            "service_tier": result.get("service_tier", ""),
            "workspace_id": result.get("workspace_id", ""),
            "uncached_input_tokens": result.get("uncached_input_tokens", 0),
            "output_tokens": result.get("output_tokens", 0),
            "cache_creation_tokens": cache_creation.get("ephemeral_1h_input_tokens", 0)
            + cache_creation.get("ephemeral_5m_input_tokens", 0),
            "cache_read_tokens": result.get("cache_read_input_tokens", 0),
            "web_search_requests": result.get("server_tool_use", {}).get("web_search_requests", 0),
        })
```

The function then writes the rows with `csv.DictWriter` to `usage_data.csv` by default. The file holds token and search counts, while dollar amounts come from the separate `cost_report` endpoint.